**Fetching a PDF returns `content_too_large`. Fix?**

Look at what is already in the conversation. With the Claude API's web fetch tool, a fetched PDF that would push the request past the PDF page or size limits comes back as a `web_fetch_tool_result` error carrying the `content_too_large` code:

```json
{
  "type": "web_fetch_tool_result",
  "tool_use_id": "srvtoolu_a93jad",
  "content": {
    "type": "web_fetch_tool_result_error",
    "error_code": "content_too_large"
  }
}
```

Those limits are measured on the request, not just the new file. Earlier PDFs and images in the conversation count toward them too. Removing attachments you no longer need and trying again can be enough for the same fetch to go through.